A hobbyist is making a video hangout app for her book club. Her Android phone is now paired with her computer and shows up in the device list, and she wants to get the app onto it and see it open.

The app uses the Zoom Video SDK in Flutter, so the relevant instructions are in the Flutter setup guide of the Zoom plugin, a partner-built Claude plugin in Anthropic's knowledge-work-plugins GitHub repository. Once the phone is connected over ADB (Android Debug Bridge), the guide runs the app with a single command:

```bash
flutter run -d <device-id> --debug --no-resident
```

She replaces `<device-id>` with her phone's identifier and keeps the two flags, `--debug` and `--no-resident`, as the guide writes them. This command follows the guide's device steps: `adb pair <ip:pair-port> <pair-code>`, then `adb connect <ip:connect-port>`, then `adb devices -l`.